Global Standard is the deployment type that Claude in Microsoft Foundry offers under both of its hosting options, Hosted on Azure and Hosted on Anthropic. It is one of two deployment types in which Claude is available in Foundry resources. The second type, US Data Zone Standard, has narrower availability: it exists only for deployments configured as Hosted on Azure. Both hosting options are Anthropic-operated services, and they are named after the infrastructure on which inference runs.